The CMakeLists.txt template in the Zoom plugin's video-sdk/linux skill defines a project called `ZoomVideoSDKBot` for the Zoom Video SDK for Linux. It sets a minimum CMake version of 3.10 and the C++14 standard, locates glib-2.0 through PkgConfig, and links the executable against `videosdk`, the GLib libraries, `pthread`, `z` and `lzma`. These are the relevant lines, with the include, link-directory and executable commands left out:

```cmake
cmake_minimum_required(VERSION 3.10)
project(ZoomVideoSDKBot)

set(CMAKE_CXX_STANDARD 14)

find_package(PkgConfig REQUIRED)
pkg_check_modules(GLIB REQUIRED glib-2.0)

target_link_libraries(${PROJECT_NAME}
    videosdk
    ${GLIB_LIBRARIES}
    pthread
    z
    lzma
)
```